Worried about double counting, a developer at an airline loyalty program added a deduplication step to her Claude Code usage download and scheduled it for the middle of the night, when nobody was coding. With thousands of engineers, the download took many requests, and she assumed fresh activity would shuffle the rows between them.

The Claude Code Analytics API, part of the Admin API on the Claude API, handles this with cursor-based pagination, which it supports for organizations with large numbers of users. The cursor is the opaque `next_page` token, and it encodes the position of the last record returned. Each pagination session keeps a consistent data boundary, so data arriving during the download causes neither missed nor duplicated records.

She can run the job at any hour: call `/v1/organizations/usage_report/claude_code`, pass each `next_page` value as `page`, and finish when `has_more` is `false`.